Kaare Øystein Trædal, CCO at the Norwegian communications group TRY, described the company's position on AI before it chose Claude Enterprise. In Anthropic's case study he said: "We were already experimenting with AI tools across the organization, but recognized the need for a more structured, enterprise-wide approach." TRY went on to evaluate several AI solutions.